Claude 4.x and similar advanced models pay very close attention to details in examples, Anthropic noted in its November 10, 2025 article "Best practices for prompt engineering for 2026." The article drew a practical consequence for anyone placing examples in a prompt: the examples should align with the behaviors the writer wants to encourage, and they should minimize any patterns the writer wants to avoid.